**Seeing an organization's newest spend limit increase requests**

To see which increases in spend limits have been requested in an organization, with the latest requests at the top, send a `GET` request to `/v1/organizations/spend_limit_increase_requests` on the Claude API. Results run from newest to oldest, so a script that wants recent activity can read from the beginning of the list. The operation is named List Spend Limit Increase Requests, and it belongs to the beta organization part of the Claude API.